**Grouping tool calls by code execution run**

One script written by Claude can make several tool calls, and a client may want to group them under the run they belong to. Programmatic tool calling on the Claude API supports this with a reference on each programmatic `tool_use` block to the `id` of the code execution `server_tool_use` block behind it. The reference is `caller.tool_id`. This Python snippet groups content blocks held as dicts:

```python
calls_by_run = {}
for block in content:
    if block["type"] == "tool_use" and block["caller"]["type"] == "code_execution_20260120":
        calls_by_run.setdefault(block["caller"]["tool_id"], []).append(block)
```

Direct calls have the caller `{"type": "direct"}` and are skipped.